**Whole-input streaming in the browser toolset**

Whole-input streaming is the only streaming mode for member calls of Claude's browser use tool (`browser_toolset_20260801`). In a streamed response, the `input` of a member such as `navigate` or `left_click` is delivered as one complete `input_json_delta` instead of a series of fragments. Relatedly, a request that declares the toolset and carries the `fine-grained-tool-streaming-2025-05-14` beta header is rejected with an `invalid_request_error`.